Claude Opus 4.7's `medium` and `low` effort levels are meant for cost-sensitive, latency-sensitive or tightly scoped work, according to Anthropic's April 2026 guidance for Claude Code. At these settings the model is less capable on harder tasks than it would be at higher effort, but Anthropic says it still outperforms Opus 4.6 at the same effort level, sometimes with fewer tokens. The `high` level balances intelligence and cost. Anthropic suggests it for running concurrent sessions or for spending less without a large drop in quality.